**Q: Any prerequisite before using Zendesk MCP Bridge in Claude?**

There is one enrollment step. To use the Zendesk MCP Bridge plugin, which brings live Zendesk Support workflows into Claude, you must enroll in the Zendesk Bridge Open EAP. The enrollment is done on the Zendesk side, by going to Zendesk Admin Center > AI > External AI. The plugin's Claude marketplace listing states this requirement and links to an announcement at https://support.zendesk.com/hc/en-us/articles/11485591370650. The plugin then works through your existing Zendesk account and permissions for tasks such as triaging, investigating, updating and reporting on tickets.